**I see a `Proxy-Authorization` header going from my Claude Code session to the proxy. What is it, and where does it end up?**

That header holds a credential Anthropic issued to the session, and the session presents it to the self-hosted Agent Proxy as `Proxy-Authorization`. The proxy takes the header off the request and sends the credential to Anthropic in a separate field of each check, the request description it sends before forwarding.

What that field contains depends on the kind of credential. When the session's credential works only through the proxy, the field carries the Anthropic token that the proxy keeps for it instead. Anthropic tokens are the runner and session tokens that the Anthropic API accepts directly.